**Tool failures returned as text**

A request for a nonexistent document does not raise an exception in the Claude Cookbook context engineering example (March 20, 2026). The tool's result is a string that names the bad path and lists the valid ones, taken from the keys of the `CORPUS` document dict:

```python
content = CORPUS.get(path)
if content is None:
    return f"Error: '{path}' not found. Available: {', '.join(CORPUS.keys())}"
```

A search with no query yields "Error: query is required.", and an unrecognized tool yields "Error: unknown tool '{name}'" with the name filled in. All of this lives in `execute_research_tool`, the Python function that dispatches Claude API tool calls by name.